**First-week audit note: taking over a Helm-deployed MCP tunnel in Claude Enterprise**

Three findings deserve a line in the audit of a tunnel someone else set up.

**Finding 1: the tunnel's generation.** Have an Owner look at the tunnel's page in claude.ai. A **Beta** badge, a **Beta token** label, or a missing **Connect tokens** section identifies a research preview tunnel. In that case, read up on upgrading from research preview first, and turn to the regular expiry and renewal routine after that.

**Finding 2: several credentials on one tunnel.** More than one connect token or certificate authority (CA) on the page is not an error, since a tunnel can hold multiples of both. This is what makes an orderly rotation possible: the new token or CA is deployed, and only then does an Owner revoke the one it replaces. Before asking for a revocation, confirm that the replacement is deployed.

**Finding 3: whether anyone watches server certificate renewal.** On a Helm install that uses a setup token or your own CA, renewal is the work of the `mcp-tunnel-cert-renew` CronJob. Confirm that an alert fires on its failed Jobs, and add one if it is missing. Record the current expiry date of the server certificate:

```bash
kubectl -n mcp-tunnel get secret mcp-tunnel -o jsonpath='{.data.tls\.crt}' | base64 -d |
  openssl x509 -noout -enddate
```

The command assumes the install name `mcp-tunnel`; substitute the install's own name if it differs. An install with your own server certificate skips this finding, because you renew that certificate yourself.